**Questions and Answers on the CLAUDE.md Management Plugin**

*What is CLAUDE.md Management, and where is it listed?*
It is a plugin that supplies tools for maintaining and improving CLAUDE.md files, the files that hold project memory for Claude. Its page in the Claude marketplace is claude.com/marketplace/plugins/claude-md-management.

*Which tasks does it cover?*
The listing names three: auditing the quality of CLAUDE.md files, capturing learnings from sessions, and keeping project memory current.

*How many installs did the listing show?*
The marketplace page for CLAUDE.md Management showed 287,247 installs.

*How does a user start an audit?*
The audit is done by a skill called claude-md-improver, and a user triggers it by saying a phrase. The listing gives two: "audit my CLAUDE.md files" and "check if my CLAUDE.md is up to date".

*Is there a separate way to capture session learnings?*
Yes. That job belongs to the plugin's `/revise-claude-md` command, which a user runs after a productive session.

*Will the plugin edit files without asking?*
No. According to the listing, CLAUDE.md Management shows its proposed changes as diffs, meaning a view of how the new text would differ from the old, and it applies those changes only when the user approves them.